**Q: We record ordinary Zoom Meetings and want the files in S3. I assume Zoom's Bring Your Own Storage feature covers that?**

It doesn't. According to the BYOS (Bring Your Own Storage) guide in the Zoom plugin for Claude, BYOS works for Video SDK only. Zoom Meetings use a different approach, which the guide calls the Recording Download Pipeline.

With BYOS, Zoom writes directly to your S3 bucket during recording. You need just the bucket and credentials, and the guide lists no bandwidth cost because the files go straight to S3. The Recording Download Pipeline starts after the recording completes: you download the files from Zoom and upload them to S3 yourself. That takes a webhook server plus download code, and you pay for the download.